Priya's research assistant connects to a lab's data service and works well, yet it never hears when the lab adds a new analysis action. She assumed that updates would flow automatically once the connection existed.

In the Model Context Protocol (MCP), version 2026-07-28, change notifications are opt-in. An MCP client, the part of the AI application that talks to one MCP server, receives them only after it asks. It asks by sending a `subscriptions/listen` request, which opens a long-lived notification stream. The request's params include a `notifications` filter naming the event types that the client wants. For changes to the server's tool list, the filter looks like this:

```json
"notifications": {
  "toolsListChanged": true
}
```

Priya's client needs to send that request and keep the stream open. Tool list notifications also require a server that declared `"listChanged": true` in its tools capability.